**Reaching a customer who has no active PayPal account**

A payment reminder should not vanish just because PayPal could not deliver it. Delivery through PayPal depends on the customer having an active PayPal account, so a send error is possible. In that case the reminder gets queued as a mail draft, and the switch is reported with the line "PayPal send failed for [customer] — queued as [mail app] draft instead." Both the claim about PayPal and this instruction to Claude come from invoice-chase, a skill in Anthropic's small-business plugin.